**Strict claim lists and Claude Managed Agents tokens**

Verification code is sometimes written around a fixed list of fields, say `iss`, `sub`, `aud`, `tenant`, `workspace` and `agent_id`. For the JWTs that Anthropic posts to your token endpoint on behalf of Claude Managed Agents, a claim outside the set your server knows should simply be ignored. This guidance applies to authorization servers that accept workload authorization grants, the beta feature that gives agents access tokens for an MCP server.